**Can I pull only the group-level shares for a member's personal plugin, newest first?**

Yes. Call `GET /v1/organizations/plugins/{plugin_id}/shares` in the Plugins API and filter by `target_type`. The endpoint lists who the owner of a member-owned plugin has shared it with, and there are three kinds of target: `organization` means every member, `rbac_group` means a group, and `organization_member` means one named member. For your case, filter on `rbac_group`.

Results are ordered by `granted_at` descending, so the newest come first without extra sorting. You need a Claude Enterprise organization and an Enterprise Admin API key with the `read:plugins` scope. A listed share gives access only while that kind of sharing is turned on in claude.ai.